Marta runs the back office of a catering company, and the way her team confirms event bookings has never been written down. She wants a proper document for it and wonders where Anthropic keeps a tool for that job. The answer is the process-doc skill, part of the Operations plugin in the GitHub repository anthropics/knowledge-work-plugins, defined in the file operations/skills/process-doc/SKILL.md. It documents a business process as a complete standard operating procedure (SOP), with flowcharts and a RACI matrix, a table showing who is Responsible, Accountable, Consulted and Informed for each step. The plugin is designed primarily for Cowork, Anthropic's agentic desktop application, and also works in Claude Code. Marta installs it with two commands:

```bash
claude plugin marketplace add anthropics/knowledge-work-plugins
claude plugin install operations@knowledge-work-plugins
```